**Q: My Claude Managed Agents agent reads support tickets and has a memory store attached with default settings. Any risk?**

Yes. In Claude Managed Agents (beta), a memory store is attached as `read_write` when you don't choose otherwise, so your agent can currently save text to it. Later sessions treat whatever was saved as trusted memory. Tickets are untrusted input, meaning text that someone outside your team can write, and such text could lead the agent to save content that future sessions then trust.

Attach the store as `read_only` unless the agent really must write to it. That recommendation covers every kind of untrusted input, including webpages, search results, emails, uploads, repository files and relayed end-user messages.